**Q: I heard Claude Managed Agents only works by setting a goal and letting it loop until done, with no ordinary prompt-and-reply mode. True?**

That's mistaken, because both styles are supported. Claude Managed Agents, which Anthropic describes as purpose-built for Claude, has a feature in which the developer defines outcomes and success criteria, and Claude then self-evaluates and iterates until it gets there. Anthropic's April 8, 2026 announcement listed that feature as a research preview, with access by request. Managed Agents also supports traditional prompt-and-response workflows, which Anthropic offers for cases where the developer wants tighter control.